**Operator service account: replace versus archive**

The operator service account is the one account able to bill customers linked to a Linked billing app (beta on Claude Platform). After customers have linked, two edits to it interrupt billing to different degrees.

| Action | What stops |
| --- | --- |
| Changing to another service account | Billing through customers' OAuth tokens |
| Archiving the account | All billing as your app |